**Side by side: fallback reads for local and remote sessions in the Compliance API**

Claude Platform's Compliance API separates local sessions, which run on users' machines, from remote sessions, which run in the cloud. Each has a case in which the first choice of request is refused with a 400 `invalid_request_error`, and each fallback has a limit.

**Local: one transcript is too big.** The error code `transcript_page_read_limit_exceeded` comes only from `GET /v1/compliance/apps/sessions/local/{session_id}/messages`, for a page of a very large session. A newest-first read falls back to reading the session oldest first. Overlap between the two reads is harmless, because a message's `id` is identical in both and duplicates can be dropped on that field.

*Limit:* the oldest-first read can fail with the same code. No retry follows. The exporter holds on to the pages already read, records the session as incomplete, proceeds to other sessions, and the team contacts its Anthropic representative with the `request-id` response header.

**Remote: the list refuses a filter.** On `GET /v1/compliance/apps/sessions/remote`, two fallbacks apply:

- A starting bound for `order_by=updated_at` cannot reach back more than 30 days. Older sessions are read by listing in the default order, `order_by=created_at`.
- The `project_ids[]` filter refuses classic projects and projects with too many sessions. The client lists without it and keeps the sessions whose `claude_project_id`, the field in which each session names its project, matches.

*Limit:* the list without `project_ids[]` leaves out some sessions, so the matched set may be smaller than the project's full set.